Jonas's deployment check for a retail analytics agent keeps failing. He sends the model's identifier as text, compares it with what the service returns, and the two never match.

The shapes differ. In the example for Create Agent (`POST /anthropic/v1/agents`) in the Claude Managed Agents beta on Amazon Bedrock, the request sends a plain string, `"model": "us.anthropic.claude-sonnet-5-5"`, while the response returns `model` as an object:

```json
{
  "id": "us.anthropic.claude-sonnet-5-5",
  "effort": {"type": "low"},
  "inference_geo": "inference_geo",
  "speed": "standard"
}
```

The inference profile ID that he sent is in `id`, so Jonas compares his string with that nested field. Alongside it are `effort`, which describes how hard Claude works on each inference call, `inference_geo` and `speed`. The values `low` and `standard` are example values. A request can also send the ID as `id` in an object.